An installed copy of the Anthropic CLI may be too old for a feature, for example below 2.15.0 when Amazon Bedrock is needed. On Linux, WSL and macOS the fix is to repeat the original install line, because the `ant` install script also upgrades:

```sh
curl -fsSL https://platform.claude.com/install/ant.sh | sh
```

If one particular release is wanted in place of the latest, change the last part of the pipe from `sh` to `sh -s X.Y.Z`, where `X.Y.Z` is the version number.